A support engineering lead at a furniture company runs a bot that hands each customer to one of several specialist agents. She wants to practice restructuring such a system on something safe before touching her own.

The GitHub repository anthropics/single-agent-loop-kit includes an example for this in `examples/support-desk`. It is the support agent of Tamberwick Home, a made-up appliance retailer, built as a router in front of six specialist subagents and kept in `app/`. Each subagent has its own prompt, tools and context.

The example's `RUNBOOK.md` has Claude Code audit that system, fold one subagent (step 3 of the kit's single-agent-loop skill), and show the before and after numbers. She begins by opening a terminal in the example folder:

```bash
cd single-agent-loop-kit/examples/support-desk
```